**Optional fields of the tool search tools**

`tool_search_tool_bm25` and `tool_search_tool_regex`, the two tool search tools of the Claude beta Messages API, share four optional fields beyond `type` and `name`. `allowed_callers` is an array whose values can be `"direct"`, `"code_execution_20250825"`, `"code_execution_20260120"` or `"code_execution_20260521"`. `defer_loading` and `strict` are booleans. `cache_control` takes a `BetaCacheControlEphemeral` object or `null`.

```json
{
  "type": "tool_search_tool_regex_20251119",
  "name": "tool_search_tool_regex",
  "allowed_callers": ["direct"],
  "strict": true
}
```